**Organization settings > Claude Science** (claude.ai/admin-settings/claude-science) is where an Owner turns on Claude Science for an organization on a Team or Enterprise plan. Claude Science is the set of plugins and interactive viewers for analyzing data, searching the literature, and exploring results in a Claude chat. The Owner's step comes first on these plans. Afterward, a member whose Owner hasn't already installed the plugins for them adds the plugins at claude.ai/science.